A freelance developer writing her first tool server in TypeScript wants a template for the body of each tool: what to return when the work succeeds, and what to return when it throws.

The MCP best practices reference of the mcp-builder skill (anthropics/skills repository) shows this pattern:

```typescript
try {
  const result = performOperation();
  return { content: [{ type: "text", text: result }] };
} catch (error) {
  return {
    isError: true,
    content: [{
      type: "text",
      text: `Error: ${error.message}. Try using filter='active_only' to reduce results.`
    }]
  };
}
```

The operation runs inside `try`. Success returns a `content` array holding one text item with the result. Failure is caught and returned as an object with `isError: true`, whose text combines `error.message` with a suggested next step, here trying a filter to reduce results. This follows the reference's rule that tool errors are reported within result objects, not as protocol-level errors. She replaces `performOperation()` and the suggestion with her own.